A concert ticket booking agent tidies its history by deleting any reasoning entry that has no words in it. The developer figured a blank entry meant a failed response, yet these responses from the Claude API ended normally, with `display` set to `"summarized"`.

A summary of Claude's thinking can be absent even when nothing went wrong, so code must always accept an empty `thinking` field. The block remains valid if it has a `signature`, the opaque field that holds the full thinking in encrypted form and lets the API restore the reasoning on later requests.

The agent should skip blank text when rendering and keep the block itself. It sends the block back the usual way, by adding the response's `content` to `messages` as one unchanged assistant message. Returning tool results requires every thinking block of the turn in progress, and dropping part of a run of blocks causes a 400 error.